**What `eager_input_streaming: true` gives up**

Setting `eager_input_streaming: true` on a user-defined tool stops the Claude API from buffering each tool-input parameter on a streamed request. Without that buffer, the API neither validates nor coerces the parameter. The `partial_json` fragments a client accumulates from `input_json_delta` events can then go wrong in two ways: they can be cut off mid-parameter at `max_tokens`, or they can be invalid JSON the model emitted. On Claude Opus 5.6 and Claude Sonnet 5.6, a tool that also sets `strict: true` is still checked.